A dropdown greets every user of a chess club's tournament helper: "Save a file" or "Run a calculation." Organizers complain that they just want pairings and do not know which action produces them.

Claude Managed Agents (beta) makes the dropdown unnecessary. In its agent loop, Claude reads the user's message and determines which tools to use, and Claude Managed Agents runs those tool calls. The developer only declares what is available. This Python SDK call gives `claude-opus-5-6` the prebuilt toolset, which includes bash and file operations, with the unneeded web tools disabled:

```python
agent = client.beta.agents.create(
    name="Tournament Helper",
    model="claude-opus-5-6",
    system="You help organize chess tournaments.",
    tools=[
        {
            "type": "agent_toolset_20260401",
            "configs": [
                {"name": "web_search", "enabled": False},
                {"name": "web_fetch", "enabled": False},
            ],
        },
    ],
)
```

The organizer's request then goes to a session as a `user.message` event, and `claude-opus-5-6` chooses among the enabled tools.